# Decision Guide: When the Early Reachability Audit Turns to the User

The Early Reachability Audit is stage 2 of the attack-surface-analysis skill in the Claude Security plugin for Claude Code. It maps code that can run before authentication, without victim interaction, or ahead of the protocol state that should gate it. Its instructions name the situations in which Claude should not decide alone.

**Is a trace incomplete?** A trace is the recorded path that proves an item is reachable. If Claude cannot finish one, and the item would rank high on exposure and complexity, it is told to pause and ask the user.

**Does the message ordering look deliberately different from the written definition?** Implementations often diverge for compatibility with non-conforming peers. When the divergence looks deliberate and the intent classification hinges on evidence the code does not show, Claude pauses and asks.

**Is intent still unclear?** Every inventory item is classified, with recorded evidence, as intended-early (its function requires running before the boundary), unintended-early (nothing about its function requires that) or unknown. Unknowns are queued for the user. Whatever its class, the item still records the boundaries it is early against, the configuration it requires or none, its sensitivity properties and its complexity numbers.

**Has a likely vulnerability appeared mid-audit?** Claude is told to flag it immediately and to treat the details as sensitive. All reporting, coordinated disclosure included, is left to the user.

**Is the next step external?** For contacting upstream, filing a report or publishing anything externally, the instruction reads: "STOP, the user does this."